`WorkloadIdentityCredentials` passes Workload Identity Federation settings explicitly to the Anthropic Python SDK client through its `credentials` argument. It takes an `identity_token_provider`, here an `IdentityTokenFile` pointing at the identity provider's token, plus the federation rule, organization, service account and workspace IDs. Calls to the Claude API then proceed as usual.

```python
from anthropic import Anthropic, WorkloadIdentityCredentials, IdentityTokenFile

client = Anthropic(
    credentials=WorkloadIdentityCredentials(
        identity_token_provider=IdentityTokenFile(
            "/var/run/secrets/anthropic.com/token"
        ),
        federation_rule_id="fdrl_...",
        organization_id="00000000-0000-0000-0000-000000000000",
        service_account_id="svac_...",
        workspace_id="wrkspc_...",
    ),
)

message = client.messages.create(
    model="claude-opus-5-6",
    max_tokens=1024,
    messages=[{"role": "user", "content": "Hello, Claude"}],
)
```